**Organization API and Admin API support in the Anthropic Java SDK, 2.58.0 to 2.61.0**

Organization API endpoints were first supported in Anthropic Java SDK 2.58.0 (2026-08-26). Version 2.60.0 (2026-09-01) added organization compliance settings in the Admin API and pagination on the organization rate limit list endpoints. Version 2.61.0 (2026-09-04) added Claude Tag category and user breakdowns to usage reports. The Organization API endpoints became generally available in version 2.67.0 (2026-09-30).